**Briefing for study teams: aims, limits and version control of the anthropics/healthcare protocol template**

This briefing covers the clinical trial protocol template included with the clinical-trial-protocol skill in Anthropic's anthropics/healthcare repository.

**Standard.** The template aims to assist investigators in writing a comprehensive protocol that meets ICH-E6. That name is short for the International Conference on Harmonisation (ICH) Guidance for Industry, E6 Good Clinical Practice: Consolidated Guidance.

**Claimed benefits.** By the account of its preface, the template helps prevent loss of data, keeps uncertainty in the interpretation of outcomes to a minimum, and helps investigators work through the science behind their assumptions. The preface also expects oversight entities to find review easier when protocols share a common structure and organization.

**Limit.** An Investigational New Drug (IND) or Investigational Device Exemption (IDE) submission requires more than this document, which is only one piece of the necessary information. The template refers readers to the Code of Federal Regulations (CFR) for complete details: 21 CFR Part 312 for IND submissions and 21 CFR Part 812 for IDE submissions.

**Version control.** The template gives two reasons for controlling versions. One is to track the protocol's development, revisions and amendments. The other is to ensure that all staff conducting the study use the correct version. Each revision calls for updating the version number and date in the footer of every page. Once a protocol is approved and "final", changes to it mean maintaining the protocol amendment history, for which the template points to Section 10.4.